**Q: One of our board committees got renamed and we're taking on entity work. How do I change my corporate-legal plugin settings after setup?**

The corporate-legal plugin from Anthropic's claude-for-legal repository keeps your answers in a practice profile, a plain text file at `~/.claude/plugins/config/claude-for-legal/corporate-legal/CLAUDE.md`. For a quick change like a renamed committee, edit that file directly. For larger changes, rerun the setup skill with a flag:

```
/corporate-legal:cold-start-interview --redo
/corporate-legal:cold-start-interview --module [m&a | board | public | entities]
/corporate-legal:cold-start-interview --check-integrations
```

`--redo` runs a full re-interview. `--module` adds or refreshes one module, so `entities` covers your new entity work. `--check-integrations` re-checks what is connected.